A lawyer flagging off-market provisions, an analyst drafting an Investment Thesis, a reviewer hunting broken cross-references, and a writer removing passive voice can all use the same tool inside Microsoft Word. Their tasks correspond to four groups of example prompts from Anthropic: legal contract review, finance memo drafting, document QA and consistency, and general document editing. The tool is Claude for Word, an add-in generally available on Pro, Max, Team, and Enterprise plans. It is not recommended as a substitute for legal or financial judgment.